Priya is building a transcript viewer for her company's remote sessions. Between the prompts and replies she keeps finding entries with no text and no tool arguments, and she has been hiding them as blank rows.

They are control events. The Compliance API's "Retrieve remote session messages" endpoint returns them in entries whose `role` is `control`:

```
GET /v1/compliance/apps/sessions/remote/{claude_remote_session_id}/messages
```

A content block with `type: "control"` records something like a permission request for a tool call, an answer to that request, or a request about a tool call on the user's own computer. It carries identifiers and decisions only, never the tool's input or output. Priya should display these blocks as permission events, and take arguments from `tool_use` blocks and output from `tool_result` blocks. Calls and approvals can be incomplete, and an `allow` does not prove that a call ran.